Each time a commercial loan officer reviews a borrower, she pulls three kinds of material from three places: the financial numbers, a measure of how likely the borrower is to default, and written judgment about the business. She would like one place that covers all three.

Moody's Credit MCP, available through the Claude marketplace, is described in its listing as providing a unified layer across the core credit data categories commonly used in risk assessment. That layer offers financial analysis, default risk metrics and qualitative insights.

These three offerings correspond to her three piles. Financial analysis covers the numbers, default risk metrics address the chance that a borrower fails to pay, and qualitative insights supply the non-numeric view. Since the layer is unified, the categories are reached together through Moody's Credit MCP instead of being gathered one by one.